Claude's legal connectors and practice-area plugins are open source, and they are available in Claude Cowork, according to Anthropic's Claude changelog. The set consists of more than 20 MCP connectors, which link Claude to legal software, and 12 plugins, one per legal role. Enterprise admins enable the connectors and plugins in workspace settings.